Automation of organization upkeep needs an interface that a program can call. On Claude Platform, that interface arrived on November 21, 2024, when Anthropic let users manage the resources of their organization programmatically. A developer looking for the feature that handles this kind of task would look for the Admin API.